**I always thought `proxy unavailable: the Anthropic API could not be reached` was purely a network fault. Our network looks healthy, though. Could a misbehaving session cause it?**

Yes, load can produce this error too. Anthropic can refuse a self-hosted Agent Proxy's calls when the sessions behind your proxies send an unusually high number of requests. A session stuck in a loop is one example of how that happens, and the fix is to stop that session. The proxy's log has an `agent_proxy_forward_complete` line for each request that it reads and finishes forwarding, apart from relayed GitHub traffic and WebSocket connections to the Anthropic API, so it shows you the traffic passing through.